**I'm new to this and we're on Claude Enterprise. Which of our arrangements with Anthropic show up when I pull the org's effective settings?**

For a Claude Enterprise organization, the Compliance API endpoint `GET /v1/compliance/organizations/{organization_id}/settings` reports these:

- Claude Code zero data retention
- customer-managed encryption keys (CMEK)
- US-only inference
- the HIPAA configuration for Claude Code and Cowork
- the unified HIPAA configuration, named `hipaa_full_configuration_enabled`

The HIPAA compliance and Access Transparency settings appear as well, because the response always includes them. Each of these settings says whether the arrangement is in place at the organization level, and a retention setting on an individual workspace is not reflected. The API zero data retention setting is a different one, reported for Claude Console organizations.